Claude Haiku 5.5 holds the cheapest row in the Message Batches API price table, $0.05 / MTok input and $0.25 / MTok output, where MTok is one million tokens. That row is restricted to prompts of up to 100,000 tokens. A prompt over 100,000 tokens is billed at $0.25 / MTok input and $1.25 / MTok output instead. Even the higher tier is half of what Claude Haiku 4.5 costs in batches, namely $0.50 / MTok input and $2.50 / MTok output.